So that developers, researchers and practitioners of AI in education can examine, reuse and help improve their quality standards, Anthropic and Learning Commons released their K-12 evaluation criteria in the open. By their account the criteria are grounded in expert input and an extensive review of the literature, yet they are not final, and revision is intended as the field learns more and receives feedback. The criteria are the rubrics in the `evals` directory of anthropics/k12-teacher-skills.